**Auto mode's classifier fallback and its end date**

The classifier fallback in Claude Code's auto mode lets the client send its own classifier requests when server-side review fails. It can apply when an LLM gateway removes the review's `anthropic-beta` value, the `safeguards` field or `safeguard_results`, when tool-use IDs are rewritten, or when a `400` names the value or field. The fallback ends on February 16, 2027, in Claude Code v2.1.345 or later. From v2.1.319, `ANTHROPIC_BASE_URL` sessions with feature-flag fetching turned off by a variable can already lack it. Responses that are cut short or unreadable end in denials with no verdict.